**Support ticket: trimming an administrator's reach on Claude Platform**

**Request.** "Our quarterly membership review found that Devraj can reach all of our workspaces, though he now maintains only one. Please remove him from the rest. He is leaving the company next month, so also confirm that the integrations he built will survive."

**Reply.** Reviewing workspace membership periodically, so that only appropriate users keep access, is one of the recommended practices for Claude Platform workspaces. The others include planning the structure up front around billing, access control and usage tracking, and setting spend and rate limits that prevent unexpected costs and share resources fairly.

The removals can't be done as written. Devraj holds the organization admin role, which makes him Workspace Admin in every workspace automatically. While he keeps that role, his workspace role can't be edited and he can't be removed from any workspace. His organization role has to change first.

Once he is demoted to developer or user, he loses every workspace except those where a role was manually assigned to him. If the workspace he maintains isn't among them, add him to it by hand. Promoting him back to admin or billing would restore automatic access to all workspaces.

For the integrations, the API key type decides the outcome:

- A **service account key** keeps working after the person who created it is removed. It stops working in a workspace shortly after the service account itself is removed from that workspace, so leave those accounts in place during the cleanup.
- A **workspace key**, meaning a legacy key with no owner, continues to work when a user is removed from the workspace.
- His **personal keys** are archived when he is removed from the organization.